**Saving a Zoom recording in Node.js and in Python**

To download a Zoom recording in Node.js, the request goes to the recording's URL with a Bearer token, and the file is then read into a buffer:

```javascript
const response = await fetch(downloadUrl, {
  headers: { 'Authorization': `Bearer ${accessToken}` },
  redirect: 'follow'
});

const fileBuffer = await response.arrayBuffer();
```

Python handles the file in pieces. It calls `requests.get(download_url, headers={'Authorization': f'Bearer {access_token}'}, allow_redirects=True, stream=True)` and writes each chunk from `response.iter_content(chunk_size=8192)` to a file. Both versions appear in the API Architecture guide of the partner-built Zoom plugin in anthropics/knowledge-work-plugins.